Both built-in web tools of self-hosted Claude Managed Agents, `web_search` for searching and `web_fetch` for reading pages, run on the inference provider's side. The provider carries out every search and every fetch, and none of that work happens inside your sandboxes. As a result, the network rules that you set for a sandbox don't govern what these two tools do. Limits on which sites they can read come from the agent's own web search and web fetch restrictions and from server-wide `web_tools` settings.